**What goes in the JSON body when creating a Zoom webinar?**

The REST API webinars reference in the partner-built Zoom plugin (anthropics/knowledge-work-plugins repository) gives this example body for `POST /users/{userId}/webinars`:

```json
{
  "topic": "My Webinar",
  "type": 5,
  "start_time": "2024-01-15T10:00:00Z",
  "duration": 60,
  "settings": {
    "host_video": true,
    "panelists_video": true,
    "registration_type": 1
  }
}
```

Four plain fields sit at the top level: `topic`, `type`, `start_time` (a timestamp in the form shown) and `duration`. Alongside them is a `settings` object holding `host_video`, `panelists_video` and `registration_type`. The values are sample data, so substitute your own; the `type` of 5 here denotes a single webinar.